An in-house M&A lawyer is short on budget and considers skipping the outside firm for the board's approval of a merger. The drafting tool she uses displayed a caution about big deals, and she suspects it's a standard disclaimer.

The tool is the `/written-consent` skill in the corporate-legal plugin of Anthropic's claude-for-legal repository, and it addresses that suspicion directly: "It does not replace outside counsel review for major transactions — the scope warning is genuine, not boilerplate."

That scope warning says the skill is designed for day-to-day consents with direct precedents, such as officer appointments, equity grants, annual authorizations and standard contract approvals. For major one-off actions, including M&A transactions like asset purchases, stock purchases, mergers and investments, it says outside counsel review is prudent regardless of what the skill produces. Its pre-circulation prompts also include the check "For major actions: outside counsel has reviewed."